**Worked example: a refund agent in Cresta Conductor**

This hypothetical walkthrough follows a team using Conductor, Cresta's natural language agent builder on the Claude Agent SDK, to create an agent for refund requests.

**Describe the agent.** The team states what it wants to build. Conductor guides the work from a grounded blueprint through implementation, evaluation, and optimization, with the aim of turning complex business context into a production-ready agent.

**Consider the hard cases.** Customers may request a refund without naming the purchase, request one after the return window has closed, or raise a billing problem and a login issue together. A correct reply may depend on checking the purchase, the refund policy, account history, or payment status.

**Set the boundaries.** Conductor uses historical conversations to help the team see where a human should remain in the loop and where the model can adapt. Renjie Li, Engineering Lead for Cresta Conductor, cautioned that going too deterministic (too far toward explicit rules) produces a giant decision tree of every possible branch, while enterprise-critical workflows must work all the time, especially in highly regulated industries with low risk tolerance. Suppose the team makes the return-window check deterministic and leaves the conversation about which purchase is meant flexible.

**Test the rule.** The developers still have to test the return-window check against the requirement it enforces. If the refund policy changes, they revise the test.

**Keep what was learned.** Conductor helps the team turn the build's lessons into a reusable memory artifact that captures patterns, business rules, and evaluation approaches, and the team can share it with colleagues as a skill. Once the agent has launched, production interactions, workflow outcomes, and feedback become signals for the next improvement.